**Reading one part of a page instead of the whole tree**

Sometimes only one region of a page needs to be read, for example when a full accessibility tree would exceed the 50,000-character output cap. The browser toolset in the Claude Platform's beta Messages API handles this by letting `read_page` start from a chosen element and return just its subtree. Without such a starting element, the tool reads from the root of the page. The element reference is supplied in the parameter called `ref`.

```json
{ "type": "tool_use", "id": "call_3", "name": "read_page", "toolset_name": "browser", "input": { "ref": "ref_7" } }
```